A build engineer, Carlos, runs the MCP Inspector's CLI in short-lived test jobs. He doesn't want it probing for an operating system keychain, and the credentials it acquires don't need to outlast the job.

The MCP Inspector keeps credentials such as OAuth tokens in a secret store. `MCP_INSPECTOR_SECRET_STORE` picks that store outright and skips the keychain probe. It accepts `keyring`, `file` or `memory`, case-insensitively, so `MEMORY` works too. The memory store lasts for the session only, which suits Carlos:

```bash
export MCP_INSPECTOR_SECRET_STORE=memory
mcp-inspector --cli node build/index.js -- --method tools/list
```

Every client reads the variable: web, CLI, TUI and `mcpdo`, the experimental connection client. An empty value counts as unset. Any other value, such as `keychain`, is ignored with a warning.